A JSON body with `"type": "session_thread"` and `"status": "idle"` is what the example success response looks like when a Managed Agents thread is retrieved on Amazon Bedrock (beta, Claude API). Besides `type` and `status`, the top level holds identifiers (`id`, `session_id`, `parent_thread_id`), time fields (`created_at`, `updated_at`, `archived_at`) and nested objects (`agent`, `stats`, `usage`). The example is the 200 response of Get Session Thread (Amazon Bedrock).